A seed company lets one bulk job at a time edit its spring catalogue, guarded by a lock. The developer releases the lock at the first report of a problem, and the code later complains about a final message for a job that it already considers closed.

The jobs are dynamic workflow runs in Claude Managed Agents (beta). A run that ends with `result.type: "error"` reports the same error twice: first on `workflow_run.error`, then inside the `result` of `workflow_run.status_ended`. The client should keep tracking the run until `workflow_run.status_ended` arrives, as it is always the last status event.

```python
def on_run_error(event: dict):
    note_problem(event["workflow_run_id"], event["error"])

def on_status_ended(event: dict):
    release_lock(event["workflow_run_id"])
```

`note_problem` and `release_lock` are the company's own Python helpers. When `workflow_run.error` has a `null` `workflow_run_id`, no run was created, as with a start that the server refused, so there is no run to keep tracking.